`children_FiatValue_Between` is a filter on the TRES `transaction` query whose value is a string of two comma-separated numbers. The `tres-invoice-bill-matching` skill (TRES Finance plugin for Claude Code) sets it to a fiat window around the invoice's or bill's `origAmount`, such as ±20%. For a $0.50 bill it looks like this:

```
children_FiatValue_Between: "0.4,0.6"
```

A related filter, `children_Amount_Between`, is added only when the fiat price can't be trusted, as with pre-priced historical assets.